**Where a user activity date range stops**

A range of per-user activity in the Claude API (Claude Enterprise plan) ends just before its end date, since that UTC YYYY-MM-DD boundary is exclusive. The boundary cannot be later than today or more than 366 days past `starting_date`. A request that leaves it out gets today, fixed at the moment the first page is served, so later pages of the same sequence keep the same end. On List User Activity this boundary is `ending_date`, which is valid only when `starting_date` is also sent. The request below covers February 1 through 7:

```http
GET /v1/organizations/analytics/users?starting_date=2026-02-01&ending_date=2026-02-08
```